`SystemMessageParam` is the type in the Claude C# SDK for a mid-conversation system message, which is an instruction introduced after a conversation is already under way. It is added as an entry in the `Messages` list of a `MessageCreateParams` request. The top-level `System` parameter is not edited to carry the new instruction: it keeps the value that it had on the earlier requests.

```csharp
messages.Add(new SystemMessageParam { Content = "From now on, include type annotations." });
```